**The system-prompt prefix under tool search**

The system-prompt prefix that the Claude API assembles internally leaves out every deferred tool, meaning every tool marked `defer_loading: true`. Such a tool takes a different path. When Claude 4.5 or a later model discovers it through tool search, the API appends a `tool_reference` block inline in the conversation. It then expands that block into the full tool definition before passing it to Claude.